**Workload Identity Federation for a Managed Agents workload**

Workload Identity Federation gives an application short-lived Claude API access tokens, which leaves no long-lived Claude API key to leak. For Claude Managed Agents (beta), it is the preferred way to limit a workload to one workspace: enable the rule in that workspace only. Where federation is not possible, use an API key scoped to the workspace. The limit matters because whoever can start sessions in a workspace can reference its vaults, so vaults for workloads with different trust levels belong in separate workspaces.